**user.login, user.email and appuser.email in Okta for Claude**

Three Okta fields matter when a Claude Enterprise plan or Console organization uses SCIM provisioning with single sign-on. `user.login` is the default source for the SCIM `userName` mapping and is sometimes the NameID; it may hold a plain username such as `testuser1` instead of an email. `user.email` is the recommended SAML or OIDC email claim. `appuser.email` is an app-level override of the user email, used in custom app-level attribute mapping, and it can override profile values. A common mismatch has SCIM using `user.login` while SAML sends `user.email`.